`.ListAutoPaging()` and `.List()` are the two kinds of method that the Anthropic Go SDK provides for paginated list endpoints of the Claude API. The first kind returns an iterator that walks the items of every page and requests further pages when it needs them. The second kind fetches one page and returns a standard response object, which carries helper methods such as `.GetNextPage()` for moving on to the following page. Message batches have both forms: `client.Messages.Batches.ListAutoPaging()` and `client.Messages.Batches.List()`.